**Glossary: Managed Agents vocabulary for Rust developers**

Each entry gives a Managed Agents (beta) term as it appears in Anthropic's Rust crate, `anthropic`.

**Agent.** A persistent resource that holds a name, a model, a system prompt and tools. It is created once, and later work points to it by ID.

**`ant apply`.** The CLI command that syncs version-controlled definition files. Keeping agents and their environments in such files and syncing them with `ant apply` is the recommended way to define both.

**`client.beta()`.** The starting point for every Managed Agents method, for instance `client.beta().agents().create(...)`, `client.beta().environments().create(...)` or `client.beta().vaults()`. These methods send their beta header themselves, so the caller supplies none.

**Resource module.** The module under `anthropic::types::beta` that holds one resource's types and carries its name. Vault types are in `anthropic::types::beta::vaults`, environment params are in `environments`, and agent and toolset params are in `agents`. An exact binding name should be read from the crate's `api.md` or its source instead of guessed.

**Permission policy.** A setting on the agent toolset's default config, written as `.permission_policy(...)` on a `BetaManagedAgentsAgentToolsetDefaultConfigParams`.

**`auto`.** The permission policy that `BetaManagedAgentsPermissionPolicy::auto()` produces. The name does not promise an unattended run, because a tool call under `auto` can still pause for the developer's approval.

**Event-streaming loop.** The application code that reads a session's events over SSE. Answering paused tool calls is its job: it asks a person or applies the application's own rule. With nobody watching the run it should deny, and it should never allow every paused call.